**Testing a scheduled job right now**

Not wanting to wait until Monday, Noor, who runs operations for a catering company, tries to trigger her weekly agent by hand. The call fails with a 405.

According to the troubleshooting list in the launch-your-agent Claude Code skill, a 405 on a manual run of a Claude Managed Agents deployment (an agent job set on a schedule) means that curl defaulted to GET, which is what a curl call with no body does. The fix is an explicit `-X POST` with a `{}` body:

```bash
curl -X POST -d '{}' "$BASE/deployments/$DEPLOYMENT_ID/run?beta=true" "${H[@]}"
```

In the skill's setup, `BASE` is `https://api.anthropic.com/v1`, `H` is the array of request headers including the API key, and `DEPLOYMENT_ID` is the ID returned when the deployment was created. A manual run creates a session immediately, so Noor can test the job today.